### Forcing a summary through the token counter

*Trick idea: send my oversized conversation to `/v1/messages/count_tokens` with the `compact_20260112` edit to get it compacted ahead of time. Works?*

No. The token counting endpoint never triggers a new compaction, even when the request includes that edit and the `compact-2026-01-12` beta header. What it does is apply the `compaction` blocks (summaries from earlier threshold compactions) that are already in your prompt. That makes it the right tool for a different job: checking how many tokens the conversation effectively uses after previous compactions. New threshold summaries come from ordinary Messages API requests once input tokens reach the trigger. To decide yourself when a summary is written, look at on-demand compaction.